**Design note: an MCP server's `events/poll` handler**

This note concerns a server that offers poll delivery under the MCP Events extension. It follows SEP-3415 as accepted (Final, created 2026-10-05), which the current specification supersedes wherever the protocol has since changed.

**Inputs.** A request provides `name` (the event type), `arguments` and `cursor` (the client's position). It may add `maxAgeMs`, meaning that events older than this many milliseconds are not replayed, and `maxEvents`, a cap on the batch. A typical call is `{"name": "email.received", "arguments": {"from": "*@anthropic.com", "redact_pii": true}, "cursor": null, "maxAgeMs": 300000, "maxEvents": 50}`.

**State.** The protocol requires no per-client state. Name, arguments and cursor make each request self-contained, so the handler need not remember earlier polls. A server SDK MAY still hold ephemeral derived state, such as a poll-lease table that drives lifecycle hooks or a ring buffer of recent events for emit-only event types. Neither structure is needed to answer a poll, either can be rebuilt, and no particular client is owed its contents.

**Batching.** When the available events exceed `maxEvents`, the handler returns a partial batch, an intermediate cursor and `hasMore: true`. Without `maxEvents`, it applies a default of its own.

**Pacing.** `nextPollMs` is the server's control over polling frequency. Raise it to back off when the upstream rate-limits the server, and lower it when activity picks up. Very small values may have no effect, because clients SHOULD apply a configurable floor, 1000 ms by default, that stops a misbehaving server from inducing a tight loop.

**Failures.** Return `NotFound`, `Forbidden`, `InvalidParams` or `Unsupported` as a standard JSON-RPC error response. Partial success does not exist, since there is only one subscription per request.